**Two readers on one session: do both get the live text?**

*We have a backend worker and a separate UI process, each reading the same Claude Managed Agents session. The worker asked for event deltas. Will the UI see them too, or be able to catch up on them later?*

Neither. Event deltas (the beta `event_start` and `event_delta` previews of text the model is still generating) go only to the connection that opted in, and only while that connection is open. Your UI process has to add `event_deltas[]` to its own stream request. This rule is the same for the session-level stream and for every session thread stream. Reconnecting doesn't replay deltas, and no request exists for fetching the ones a client missed. A client without previews still receives a complete, correct stream of buffered events.